**Blocking tools for a custom agent in Claude Code**

Explicitly blocking tools for a custom agent became possible in Claude Code 2.0.30, the release of Anthropic's agentic coding tool that also introduced prompt-based stop hooks. The block is declared in the custom agent's definition, through a field that this version added for the purpose:

```
disallowedTools
```